Code that parses skill usage rows from the Claude API meets quoted strings as well as numbers. In the example response for `GET /v1/organizations/analytics/skills` (Get Skill Usage, open to Claude Enterprise organizations through a key with the `read:analytics` scope), the price, spend and currency values are strings, while a count beside them is numeric:

```json
{
  "attributed_list_price": "attributed_list_price",
  "currency": "currency",
  "estimated_overage_spend": "estimated_overage_spend",
  "invocation_count": 0
}
```

The three string-valued fields in that shortened row, each holding placeholder text, are `currency`, `estimated_overage_spend` and `attributed_list_price`.